Connect tokens are one of the two token types on a Claude Enterprise MCP tunnel, and clusters or hosts use them to stay connected. A copied one is dangerous because the person who copied it could take requests that were meant for your organization's MCP servers. Cutting off that access is an Owner's job to begin, and the Owner begins immediately, working from the tunnel's page in claude.ai.